# Onboarding memo: owning the approval path of our Managed Agents client

You are taking over the C# service that drives our Claude Managed Agents sessions (beta, under `client.Beta`). Our agent uses the `auto` permission policy, under which a tool call can pause for approval. Four points cover most of that work.

**Connect before sending.** The session's SSE stream never replays past events, so a message sent first can produce events that we never see. Keep this line above the send, and keep `WithRawResponse` in it, because plain `StreamStreaming` does not connect until something reads it.

```csharp
using var stream = await client.Beta.Sessions.Events.WithRawResponse.StreamStreaming(session.ID);
```

**Recognize a pause.** For each event `e`, we read the permission and match toolset calls and MCP calls only when it is `"ask"`. `Confirm` is our helper that sends `"allow"` or `"deny"` for a call ID, and that confirmation is the whole reply for these two kinds of call.

```csharp
string? permission = e.EvaluatedPermission?.Raw();
switch (e.Value)
{
    case BetaManagedAgentsAgentToolUseEvent call when permission == "ask":
        await Confirm(call.ID, Approve(call.Name, call.Input));
        break;
    case BetaManagedAgentsAgentMcpToolUseEvent call when permission == "ask":
        await Confirm(call.ID, Approve($"{call.McpServerName}/{call.Name}", call.Input));
        break;
}
```

**Know what `Approve` receives.** Call events expose `ID`, `Name` and `Input`. `Approve` is our own code, as is `RunCustomTool` for custom tools. Each takes a name plus the input as an `IReadOnlyDictionary<string, JsonElement>`. For MCP calls we prefix the name with `McpServerName`, so a rule can consider the server as well as the tool.

**Know what `Approve` may answer.** It can ask a person or apply a rule that we wrote. If nobody is watching the run, it denies. Please reject any change that makes it allow every paused call.